To browse back over what you have already asked Claude Code, for example to revisit a recent request to run tests, scroll through your prompt history. The keys for that are ↑ and ↓, the up and down arrows. If you would prefer to search than to scroll, Ctrl + R offers a reverse search instead. Small differences exist between terminals and IDEs, so `?` is the way to confirm the shortcuts in your own session.